**Annotated script: token totals for a team workspace and the default workspace (Claude Platform, Python SDK)**

Monitoring consumption per workspace is part of routine upkeep on Claude Platform, alongside setting spend and rate limits and auditing membership periodically. This script uses the Usage and Cost Analytics API, which the Python SDK exposes under `client.beta`, to print daily tokens for a data science team's workspace next to the organization's default workspace.

```python
import anthropic

client = anthropic.Anthropic()

TEAM_ID = "wrkspc_01JwQvzr7rXLA5AGx3HKfFUJ"
DEFAULT_ID = "wrkspc_..."  # replace with the default workspace's ID

rows = client.beta.organization.analytics.usage.list(
    starting_at="2026-09-01T00:00:00Z",
    ending_at="2026-09-08T00:00:00Z",
    time_bucket_width="1d",
    workspace_ids=[TEAM_ID, DEFAULT_ID],
    group_by=["workspace_id"],
)

for row in rows:
    print(f"{row.starting_at} {row.group.workspace_id}: {row.usage.total_tokens}")
```

**Notes by line.**

* `DEFAULT_ID`: the default workspace exists in every organization and cannot be renamed, archived or deleted. This API reports its usage and costs under its own `wrkspc_` ID, so it is selected like any other workspace. The legacy Usage and Cost API differs and shows `null` as its `workspace_id`.
* `starting_at` and `ending_at`: timestamps that set the reporting period.
* `time_bucket_width="1d"`: one bucket per day.
* `workspace_ids`: which workspaces to report on.
* `group_by=["workspace_id"]`: splits the results by workspace.
* `for row in rows`: the returned value is iterated directly. Each row supplies its start time, its workspace ID under `row.group`, and its token total under `row.usage`.

Use the numbers when tuning limits, which guard against unexpected costs and share capacity fairly. A workspace limit can hold a workspace below the organization's limit but cannot raise it.